**Questions and Answers on Justification in Protocols Drafted by the clinical-trial-protocol Skill**

The clinical-trial-protocol skill in Anthropic's anthropics/healthcare repository asks Claude to give reasons for design and risk choices. Those reasons appear in the risk-benefit balance of protocol Section 2.3 and in subsection 4.2, Scientific Rationale for Study Design.

*Can a protocol accept higher risks?* It can if it justifies them by greater potential benefit or by serious disease. The balance weighs identified risks against potential benefits, compares them with the risks of standard care or no treatment, and contains an ethical justification statement.

*Is randomization always required?* No. The skill treats a randomized controlled trial as justified because it is the gold standard for efficacy, because regulators require it or on ethical grounds. It also provides for single-arm trials, which are defended by rarity of the disease, absence of a standard comparator, ethical considerations or regulatory precedent, with similar trials cited.

*When is placebo defensible?* Two cases are named: no effective treatment exists, or placebo is combined with standard care.

*What supports an active comparator?* The comparator is either the current standard of care or the one regulators prefer.

*Must participants and staff be blinded?* That depends on the endpoints. Blinding, which hides treatment assignment, serves to minimize bias when endpoints are subjective. With objective endpoints an open-label trial can be acceptable.

*How is the length of the study chosen?* The rationale rests on how long the effect is expected to take, on the disease's natural history and on similar trials.

*Do these justifications amount to approval?* They do not. The skill's README says its protocols are preliminary and are not an official FDA or IRB determination.